A GitHub repository, a file and a memory store are the three kinds of resource object named as return types for `POST /v1/sessions/{session_id}/resources/{resource_id}`, the Update Session Resource call in the Claude API's Managed Agents beta. Of these, only `github_repository` resources can have a token rotated at present. The type names are `BetaManagedAgentsGitHubRepositoryResource`, `BetaManagedAgentsFileResource` and `BetaManagedAgentsMemoryStoreResource`.